**Reading what the Claude Platform OAuth token endpoint returns**

An app that asks for `billing:attribution` and sees `workspace:inference` come back is seeing normal behavior in the Claude Platform OAuth beta: the response's `scope` field always has that value for billing connections. An ID such as `ocon_01HV9Z` arrives at the code exchange and not on refreshes, in `connection_id`. Both grants supply a `Bearer` token in `access_token`, labeled by `token_type`, with a lifetime of at most `3600` seconds in `expires_in`. The seconds left on a refresh token appear in `refresh_token_expires_in`, which is omitted if no `refresh_token` is returned.